**Q: Pointing Claude Code at a gateway with `ANTHROPIC_BASE_URL`. Which routes, which headers?**

Setting `ANTHROPIC_BASE_URL` makes Claude Code use the Anthropic Messages format with your LLM gateway. Inference goes to `/v1/messages`. A second route, `/v1/messages/count_tokens`, handles token counting and is optional.

Two request headers must be forwarded exactly as Claude Code sent them: `anthropic-beta` and `anthropic-version`. A third header is conditional. When a claude.ai login is what authenticates the request to Anthropic, the gateway must pass `Authorization` through unchanged as well. If your gateway filters headers with an allowlist, check that these names are on it.